The materiality threshold is a setting in the profile of the regulatory-legal plugin, part of Anthropic's claude-for-legal repository. It determines when a regulatory change rises to "notable", when it rises to "report" and when it is "digest only". The threshold also acts as a filter on the output of `/reg-feed-watcher`, which sweeps regulator feeds and produces a digest. It is one of the items that `/regulatory-legal:customize` can adjust.